`new AnthropicBedrockMantle({ awsRegion: "us-east-1" })` creates a TypeScript client for Claude in Amazon Bedrock, on the `bedrock-mantle` endpoint in `us-east-1`. The class comes from the package installed with `npm install @anthropic-ai/bedrock-sdk`. Its `messages.create` method takes `model`, `max_tokens` and `messages`, and `find` on `message.content` locates the first text block of the result.

```typescript
import { AnthropicBedrockMantle } from "@anthropic-ai/bedrock-sdk";

const client = new AnthropicBedrockMantle({
  awsRegion: "us-east-1"
});

const message = await client.messages.create({
  model: "anthropic.claude-opus-5-5",
  max_tokens: 1024,
  messages: [{ role: "user", content: "Explain recursion in one sentence." }]
});

const textBlock = message.content.find((block) => block.type === "text");
if (textBlock) {
  console.log(textBlock.text);
}
```